The Cyber Verification Program (CVP) is the Anthropic program that controls access to Claude Mythos 5.2 in AWS GovCloud (US). As announced on November 30, 2026, only organizations verified through CVP can use the model there, and they must also meet additional eligibility requirements. Anthropic's stated reason is to keep advanced capabilities in the hands of defenders, and it warns that "Not every applicant will qualify."